After copying a starter file, a lab technician who wants Claude to follow her group's data-analysis routine stops at the top two lines and wonders what belongs there. Her file is the template SKILL.md from the anthropics/skills repository on GitHub, the starting point for a skill, which is a folder of instructions, scripts and resources that teaches Claude to complete a specific task in a repeatable way.

Both lines contain placeholders:

```yaml
name: template-skill
description: Replace with description of the skill and when Claude should use it.
```

The value `template-skill` stands in for the skill's own name. The `description` placeholder is an instruction that asks for two things: a description of the skill, and a statement of when Claude should use it. She therefore swaps `template-skill` for a name of her own and writes a description that says what her analysis skill does and in which situations Claude should use it.